A wedding-venue marketplace finds that its twice-daily availability check has gone silent and shows as paused, though nobody on the team paused it. A teammate did archive an old vault two days ago.

The two events are connected. The check is a scheduled deployment in Claude Managed Agents (beta header `managed-agents-2026-04-01`): a bundle of an agent, an environment, optional resources such as vaults, and a cron schedule. When a trigger meets an unrecoverable session-creation error, such as `environment_archived_error`, `vault_archived_error` or `vault_not_found_error`, it records a failed run and pauses the deployment. The deployment's `paused_reason.error.type` mirrors the run's `error.type`, which distinguishes this case from a deliberate pause, where `paused_reason` is `{"type": "manual"}`.

The team should fix the referenced resource or update the deployment to use another one, and then unpause. In Python:

```python
client.beta.deployments.unpause(deployment.id)
```

Checks resume at the next scheduled occurrence, and missed ones are not backfilled.